**Q: Fingerprint comparison done: our CA is not active on the tunnel. I assume that always means generating a brand-new one?**

No, the remedy follows from the reason. On a Claude Enterprise MCP tunnel, an inactive certificate authority (CA) falls into one of two cases:

- **You supplied your own CA and it was never added to the tunnel.** Ask an Owner (an Owner or Primary Owner of the organization) to add that CA to the tunnel.
- **The CA was revoked or has expired.** Replace the tunnel's CA.

Until one of these is done, Anthropic rejects the proxy's certificate and the proxy logs `tls handshake failed` on each request. Keep in mind that a tunnel holds two CAs at most. These steps cover research preview tunnels only on release 3.0.0 or later.